**Q: I can stream a whole session's events in the Claude Platform's beta Bedrock API, but I only care about one thread. What are the URLs for that?**

A session thread has its own pair of `GET` endpoints in the beta Bedrock API, named List Session Thread Events and Stream Session Thread Events:

```
GET /anthropic/v1/sessions/{session_id}/threads/{thread_id}/events
GET /anthropic/v1/sessions/{session_id}/threads/{thread_id}/stream
```

The streaming path is shaped differently from the session-level one. A session streams from `/anthropic/v1/sessions/{session_id}/events/stream`, but a thread's `/stream` comes directly after `{thread_id}`, with no `/events` segment in between. On both thread endpoints, a built-in tool call's result can be a `user.tool_result` or an `agent.tool_result` event, so handle both.